**The code-reviewer agent in Superpowers**

The code-reviewer agent is a component of Superpowers, a skills plugin for Claude Code. Its job, as stated in the plugin's Claude marketplace listing, is to evaluate implementations. It measures them against three things: plans, coding standards and architectural principles. The listing also says that the plugin's subagent-driven development skill comes with built-in code review.